**Does exit code 1 always mean a low eval score?**

*My pipeline treats exit 1 from Claude Code's `claude plugin eval` as "the plugin scored badly". Safe assumption?*

No. Exit 1 means the suite failed, and a low score is only one cause. The causes include:

- a case scored below `--threshold`, the per-case pass mark
- a case file failed to load
- a run failed to start or ended on an API error
- no cases were found
- there was no way to ask you to trust the plugin directory
- an option was invalid
- the `--json` write failed

Exit 0 requires two things: every case scored at or above `--threshold`, and nothing else failed the run. Passing scores alone therefore don't guarantee a 0.